"Claude on Google Cloud: Monitoring and Securing Agents at Scale" is an Anthropic and Google Cloud webinar that presents a three-part approach to running agents in production. Claude agents are built with the Claude Agent SDK, guardrails are applied at every tool call, and traces and audit events are sent into Google Cloud Observability. The session offers this as its answer to how teams enforce what an agent may do and audit what it did.